**Quick way to check whether a Claude Code plugin ships hooks or MCP servers?**

*I'm new to plugins. A teammate had me install one, and I'd like a list of what's inside it without digging through its files.*

Use `claude plugin details <name>` in your shell. Claude Code starts the output with the plugin's name, version, description, and source. After that comes a section titled `Component inventory`, which lists five kinds of components: the plugin's skills, agents, hooks, MCP servers, and LSP servers.

```bash
claude plugin details formatter
```

Replace `formatter` with your plugin's name. The command needs the plugin to be loaded, which means installed, found in a skills directory, or passed with `--plugin-dir` or `--plugin-url` in the same command.